**Slack's own identifiers for a Claude Tag channel under another workspace**

Values such as `T0123ABCD` and `C0456EFGH` are Slack's own identifiers: a workspace identifier starts with `T`, and a channel identifier starts with `C` or `G`. The Anthropic Terraform provider uses this pair, as `workspace_id` and `channel_id`, to identify a Claude Tag channel under another workspace when reporting the settings level that a model or reply mode comes from. In the `anthropic_beta_claude_tag_slack_channel` data source, both sit in a nested `slack` attribute within `sources.model.slack_grid_channel` and `sources.reply_mode.slack_grid_channel`.

```
sources.reply_mode.slack_grid_channel.slack.workspace_id
sources.reply_mode.slack_grid_channel.slack.channel_id
```